A controller at a mid-sized distributor wants help at month-end, when journal entries, reconciliations and variance explanations pile up and the auditors are also asking for schedules. He would rather begin with something already set up for accounting work than describe every task from nothing.

The Finance plugin for Claude Cowork fits his situation. It covers finance and accounting workflows from journal entries and reconciliation through financial statements and variance analysis, and it is meant to speed up audit prep and month-end close and to help keep the books clean. The plugin comes with skills that serve as a starting point, among them `/sox-testing` for Sarbanes-Oxley (SOX) work and other close and compliance skills. He adds the Finance plugin to get them. In organizations where an admin manages plugins, it may not be available yet.